The term calls × time to first token opens the approximate equation for how long a Claude API task takes:

task time = calls × time to first token + output tokens ÷ output speed + everything else

Here "calls" is the number of model calls in the task, and time to first token is the delay between sending a request and the start of its response. Because the two are multiplied, reducing either one shrinks the term. They account for two of the five ways to shorten a task, though the equation is approximate and only measurement confirms a gain.